Zoom Rivet's sample patterns run a separate receiver port for each module, the receiver being the component that accepts webhooks. The rivet-sdk skill in the partner-built Zoom plugin notes this and adds a warning: if multiple modules share one port by mistake, webhook routing and verification behavior can break in non-obvious ways. The skill gives this as the reason the multi-client port strategy matters.